Activating an external storage entry for an organization has its own endpoint, POST /v1/organizations/external_storage/{external_storage_id}/activate, separate from the path used to update the entry. From Go, the Anthropic Go SDK reaches it with the beta method `client.Beta.Organization.ExternalStorage.Activate`, which hands back the entry as `*anthropic.BetaExternalStorage`. In this call `client` is the SDK client, `ctx` is a `context.Context` and `externalStorageID` is the entry's ID string.

```go
// body is an anthropic.BetaOrganizationExternalStorageActivateParams
storage, err := client.Beta.Organization.ExternalStorage.Activate(ctx, externalStorageID, body)
```